Suppose the question is how the Claude Agent SDK can be wired into a desktop application, or how Claude can help organize data and design a spreadsheet, or how Python scripts can produce an elaborate spreadsheet structure. One Anthropic sample demonstrates all three in a single Electron project: the Excel Demo. Developers should run it locally as a worked example, since Anthropic warns against putting it into production or using it at scale.